Higher job satisfaction, longer agent tenure and better customer experience were the results one company hoped for if its human agents could handle more complex interactions. Self-service mattered to that plan, since a Claude customer case study describes a time of global service shortages in which effective customer self-service was key to preventing undesirable call experiences and dissatisfied customers. The company with these aims was Humach, a customer experience solutions provider that adopted Claude in Amazon Bedrock.